**Recipe: a Python helper that extends a tool-loop request, no SDK involved**

When Claude calls a tool through the Messages API, the caller must send another request containing the result. The Python function below works on plain dictionaries that mirror the JSON bodies. `run_tool` stands for your own code that executes a tool and returns a string.

```python
def next_request(request, response, run_tool):
    if response["stop_reason"] == "end_turn":
        return None
    if response["stop_reason"] != "tool_use":
        raise RuntimeError(response["stop_reason"])

    call = next(b for b in response["content"] if b["type"] == "tool_use")
    result = run_tool(call["name"], call["input"])

    return {
        **request,
        "messages": request["messages"] + [
            {"role": "assistant", "content": response["content"]},
            {"role": "user", "content": [{
                "type": "tool_result",
                "tool_use_id": call["id"],
                "content": result,
            }]},
        ],
    }
```

The helper covers a response with one tool call, and each part has a reason.

**The checks at the top.** The `stop_reason` field drives the loop. A value of `end_turn` finishes it, and `tool_use` asks for one more request. Other stop reasons exist, so the function raises an error for them instead of guessing.

**`**request`.** A follow-up repeats everything from the earlier request and then appends two messages.

**The `assistant` message.** It carries the response's `content` array whole. Copying it unfiltered preserves any `thinking` block, which is required during tool use even when its text is empty.

**The `user` message.** A call and its result live under different roles. The `tool_use` block is part of Claude's `assistant` turn, and the `tool_result` block goes in the `user` message that comes next.

**`call["id"]`.** The result names the call it answers through `tool_use_id`, which must equal the `id` of the `tool_use` block. In Anthropic's `get_weather` example for `claude-opus-5-6`, both fields read `toolu_01T1x1fJ34qAmk2tNTrN7Up6`.